# How to make a Plugin required with curl and the Claude Plugins API

These steps set an organization-owned Plugin's installation setting to `required`, either for everyone in the organization or for one RBAC Group. They use the Set Plugin Installation Setting endpoint, which belongs to the Plugins API. That API works only for Claude Enterprise organizations, and it excludes Claude Platform (Claude Console) organizations and organizations with HIPAA readiness enabled.

1. **Get the right credential.** The endpoint accepts an Admin API key that has the `write:plugins` scope. Put the key in `ANTHROPIC_API_KEY`.
2. **Set `PLUGIN_ID`.** Use the Plugin's ID, which starts with `plugin_`, such as `plugin_01JyHfbRkZvD1gW7oTqXc3Ne`.
3. **Set `TARGET`.** Write `organization` for the organization-wide setting. For one group's own setting, use the RBAC Group's ID, which starts with `rbac_group_`. The `organization` target also ends the Plugin's inheritance of its marketplace's default.
4. **Choose the headers.** You may send `anthropic-beta: ce-plugins-2026-09-01`, but the endpoint does not demand it. If you leave that header out, `anthropic-version` becomes mandatory.
5. **Send the request.**

```bash
curl https://api.anthropic.com/v1/organizations/plugins/$PLUGIN_ID/installation_settings/$TARGET \
    -H 'Content-Type: application/json' \
    -H 'anthropic-version: 2026-10-21' \
    -H "Authorization: Bearer $ANTHROPIC_API_KEY" \
    -d '{
          "installation_preference": "required"
        }'
```

This command omits the beta header, so it includes `anthropic-version: 2026-10-21`. The key travels as a bearer token in the `Authorization` header, and the JSON body names the setting that the target is to hold. The request is a `POST`, and the identical call serves to change a setting later.